Claude Chat keeps the user present for every turn, and what it produces is text that the user reads, copies or takes elsewhere. Claude Cowork changes both the role and the result. There, the user describes the job once and checks back, and what comes out is a finished file or an action taken. The two modes therefore differ in how much attention they ask for and in what they deliver.